The Need part of the post-baseline check-in in Anthropic's single agent loop kit is exactly one question, and its wording depends on whether the eval has coverage gaps, meaning chains of agents or types of break that no task covers. Without gaps, Claude asks: "Make that change, on this eval? yes / the eval is missing something". With gaps, the question is: "Add these tasks first? add / go ahead without".